**I'm scripting the bootstrap for several AWS accounts that will use Claude Platform on AWS. Which CLI calls handle federation, and what if an account already has it?**

Two AWS CLI commands cover it. The first enables outbound web identity federation and is needed once for each AWS account. The second verifies the setting and returns that account's issuer URL.

```bash
aws iam enable-outbound-web-identity-federation
aws iam get-outbound-web-identity-federation-info
```

On an account where the setting is already on, the enable command responds with `[ERROR] (FeatureEnabled) ... already enabled`. Despite the word "ERROR", that response means the step is complete, so your script can treat it as done and continue.